**Q: One of our partners says traffic shot up last month, but our own activity records look flat. I figured the what-if-the-detective-built-this skill was only for checking payments, so it wouldn't apply here. True?**

Not true, since your case is one that the skill's description names directly. The what-if-the-detective-built-this skill, part of the "What If the Detective Built This" plugin in the Claude marketplace, says to load it when a partner reports a jump in signups, sales or traffic but your own activity records disagree. A reported traffic spike that your records fail to show fits that condition. Payments are only part of its stated use, which is investigating suspicious results before approving a payment or acting on a claim.